**Page size and ordering of Plugins API lists**

`limit` controls the page size of list endpoints in the Plugins API for Claude Enterprise. Its default is 20 and its minimum is 1, while the maximum depends on the resource:

| Resource | Maximum `limit` |
| --- | --- |
| Plugins, installation settings, shares | 100 |
| Plugin versions, marketplaces | 1,000 |

Every one of these lists is ordered newest first.